Mariana runs a small web agency and lets Claude Code hand parts of a job to helper agents. Her worry is that one of those helpers might decide it is finished while its piece of work is still incomplete, and she wants a check at exactly that moment.

The hook-development skill in Anthropic's plugin-dev toolkit covers this with the SubagentStop event. A hook is an automation script that runs in response to a Claude Code event, and SubagentStop fires when a subagent considers stopping. Its purpose is to ensure the subagent completed its task. The skill describes it as similar to the Stop hook, which runs when the main agent considers stopping, except that it applies to subagents. SubagentStop is among the events that support prompt-based hooks, so Mariana can write her completion check in natural language. The hook's input includes a `reason` field.